**Question:** I inherited a Claude Platform OAuth linked billing integration. Each customer row has one value like `uprof_01HV9Z` and another like `ocon_01HV9Z`. They look redundant. Can I drop one?

**Answer:** Keep both, because they name different objects and managing a linked customer relies on the pair. The `uprof_` value is the user profile ID. That profile lives in your organization, and your team created it in order to link the customer. The `ocon_` value is the `connection_id`. A connection is the record that linking creates, tying the customer's Claude organization to that profile.

For example, a status check with `GET /v1/user_profiles/{id}` takes the profile ID, while a revocation request that sends `connection_id` ends that one connection. Claude Platform OAuth is in beta, so these details can change.